**I've always estimated 750k words per million tokens for Claude. Does that hold for filling Claude Opus 4.7's context window?**

That estimate is too high for Claude Opus 4.7. The number of words that fit depends on the tokenizer, the component that splits text into tokens, and Claude Opus 4.7 introduced the current one. On the current tokenizer, 1M tokens is roughly 555k words, or about 2.5M Unicode characters. Your figure of about 750k words per 1M tokens describes models released before Claude Opus 4.7. When sizing input for Opus 4.7's 1M-token context window, plan around 555k words, and treat both numbers as approximations.